**Q: Is $10 per thousand the all-in price for Claude's web search, or am I missing something?**

You have one of two parts. On the Claude API, the web search tool costs $10 USD per 1,000 searches, and you also pay standard token costs for the content that the searches generate.

As an example, 250 searches add $2.50 in search charges. The pages those searches return are then billed as input tokens, so the total depends on how much content comes back. To estimate a feature's cost, count the expected searches for the first part and measure token usage for the second. A Messages API response reports both in its `usage` object: the token counts, and the search count under `server_tool_use` as `web_search_requests`.